**Q: What does a standard-speed request to Claude Opus 5.6 look like? I'm cleaning up code that used fast mode.**

It has no `speed` parameter. On the Messages API, remove `speed` (spelled `Speed` in the C# and Go SDKs), and remove the `fast-mode-2026-02-01` beta header if your code sends it. The body that remains looks like this:

```json
{
  "model": "claude-opus-5-6",
  "max_tokens": 4096,
  "messages": [{ "role": "user", "content": "..." }]
}
```

Claude Managed Agents keeps the setting somewhere else. There, remove `speed` from the agent's `model` object (`Speed` and `Model` in C# and Go). Microsoft Foundry is an exception, because the deployment sets the speed on that platform.